An `initialize` request sent to a modern-only Model Context Protocol (MCP) server, one that supports only revision `2026-07-28` or later, comes from the legacy handshake of `2025-11-25` and earlier. In any error it returns to that request, on any transport, the server SHOULD name the protocol versions it supports. Legacy clients have no fall-forward mechanism, so the message may be the only diagnostic they can surface to users.